Data that has to outlive a restart belongs in PostgreSQL when you run Claude Managed Agents on a self-hosted server. A server with no storage choice configured holds its data in memory and loses it at the next restart. The setting that changes this is `store.backend`, whose environment variable is `CMA_STORE__BACKEND`: replace the default `memory` with `postgres`. Those two are the setting's only values.